`AssumeConsole`, `CreateWorkspace`, `ListWorkspaces`, `GetWorkspace`, `UpdateWorkspace`, `RegisterKey`, `ListKeys` and `GetKey` are IAM actions needed in the first two parts of Enterprise Frontier Safeguards (EFS, in beta) setup on Claude Platform on AWS: adding cloud resources and turning on EFS for a workspace. They come in addition to the storage setup actions. To attach a customer-managed key, you also need the KMS permissions for that key.